How can a hotel group tell, ahead of time, whether its concierge chatbot will still connect once the certificate for `api.anthropic.com` changes to P-384 keys? The chatbot's Claude API calls leave the building through a gateway that nobody has touched in years.

A test host is available. `https://code.claude.com/docs` uses P-384, so the developer requests that URL with exactly the client, proxy, and TLS settings that the chatbot uses for Claude. Here that means sending the request from the chatbot's client and through the gateway.

If the TLS handshake fails with an error such as `wrong curve`, the fix on a proxy or gateway belongs on its outgoing connections. The developer enables either TLS 1.3, which is recommended, or the P-384 curve (`secp384r1`) there. Existing TLS versions and curves stay enabled, because turning them off can break connections.